The Claude GitHub App is what lets a private GitHub repository serve as a Claude plugin marketplace, meaning a Git repository that contains plugins. After selecting Add > Add marketplace on the plugins page, the user connects their GitHub account when the dialog asks and gives the Claude GitHub App access to the repository. When access is missing, the dialog says so and shows either Connect GitHub or Install the Claude GitHub App.